Claude's recommended memory export prompt, which is run in another AI service to collect memories for import into Claude, can be edited before use. Customizing it lets a person exclude any sensitive information before anything is imported. When the current AI service supports generating files, the person can also ask it to export the memory as a Markdown file and save that copy for their records.